Exempting the tunnel client is one of two choices for a TLS-intercepting forward proxy used with Claude Enterprise MCP tunnels. It means excluding `elm.relay.anthropic.com` and `maple.relay.anthropic.com` from interception. Scope the exemption to the tunnel stack's egress addresses only, so that inspection and Tenant Restrictions, a network-level access control, still cover other machines.